An application that sends the same system prompt through the Claude Messages API every minute or two has no reason to pay extra for a 1-hour cache lifetime. At that cadence the cached prefix is refreshed for free as requests keep arriving. For any prompt reused more frequently than once every 5 minutes, the recommended prompt caching choice is the default 5-minute cache.

```json
"cache_control": {"type": "ephemeral"}
```